Anyone writing an HTTP wrapper around the Skills API on Claude Platform can choose the method from the verb in the operation's name. Creating something, whether a skill or a version, happens in two operations. Listing or getting something happens in four. Deleting a skill or a version accounts for the last two, which brings the total to eight. The create pair is sent with `POST`, the four list and get operations with `GET`, and the delete pair with `DELETE`, so the wrapper needs three methods in all.